On the second of the month, a budget controller sees that an employee's temporarily increased Anthropic cap carries an expiry date of yesterday, yet the higher amount is still in force. He suspects that something is stuck.

This is expected behavior. In the Anthropic Terraform provider (public beta), the `anthropic_beta_spend_limit` resource has a read-only `auto_raise` block that describes an automatic raise on a Claude Enterprise member's per-user limit. Its `expires_at` field is the RFC 3339 datetime at which the raise expires, and that moment is the start of the limit's next period.

Expiry and revert are separate events. The limit keeps the raised amount until Anthropic reverts it some time later, so `expires_at` can be in the past while the raise is still shown. A past date in that field therefore tells the controller that the raise has expired and that the revert has not yet happened.